**Handing work to people who use other tools**

A restaurant owner has built a staff training deck, a menu design and a supplier policy doc in Claude. The print shop, the web developer and her accountant each work in other software.

Each item is an artifact, an output created with Claude, and artifacts export to files that match their type:

- A deck exports to .pptx or .pdf.
- A design exports to .pptx, .pdf or .html.
- A doc exports to Google Docs or .docx.

She sends the print shop the menu as .pdf, gives the developer the same design as .html, and passes the policy to her accountant as .docx. Designs, decks and docs are paid-plan experiences. Any artifact can also be copied or downloaded directly from the artifact window.